**Connection paths for Claude's Office add-ins**

The connection paths of Claude for M365 are the four ways that the Office add-ins can reach Claude through a third-party platform:

- LLM gateway
- Bedrock direct
- Vertex AI direct
- Foundry direct

An organization's IT admin selects one of the four during deployment. The choice does not change what people see in the add-in, because end users get the same interface regardless of the path.